Genius Council is a Claude marketplace plugin from Lex of SigmaStudioz that puts a real decision to ten named problem-solving habits. Its listing states how the answer closes: with one recommendation, the first step of that recommendation, and a tripwire. Those three elements form the ending of the plugin's response, after the members' takes and disagreements.